**Q: My Claude app is displayed in French now. Doesn't that mean voice mode automatically talks in French too?**

A: The two are controlled separately. The display language is what you choose through the profile icon and the "Language" section in Claude on web or desktop. Voice mode, the feature in which you talk to Claude and it answers aloud, has a language setting of its own, and that setting determines both the language Claude speaks and the language it listens to. So a French interface doesn't tell you what voice mode is set to. Check it by opening Settings > General and finding Voice > Language, where you can choose a language for spoken conversations.